**Advice column: "Do I need three reviewer agents?"**

*A reader writes:* "I am building a refactoring agent on Claude Managed Agents (beta) in Python. I want three separate review opinions on every change, plus tests. Is that four extra agents?"

Two extra agents are enough. Create a separate agent when a sub-task calls for a different skill. Reviewing code and writing tests are different skills, so each gets a specialist with its own model, a narrow `system` prompt and only the tools its job requires. Three reviews are one skill applied three times. A rostered agent can be spawned many times, so your lead (the coordinating agent) sends one brief to three threads of the same read-only reviewer, and each thread works in its own isolated context.

The roster is the `predefined_agents` list under `subagents` in the lead's `multiagent_20261001` block. Specialists go in by ID, and `{"type": "self"}`, meaning a copy of the lead, can sit beside them:

```python
"subagents": {"type": "enabled",
              "predefined_agents": [reviewer.id, test_writer.id, {"type": "self"}]}
```

Plan the lead's share as well. It makes the change itself, then dispatches the reviews and gives the test writer a brief complete enough to act on alone. Reports coming back are raw material. The lead removes duplicate findings, checks every remaining one against the code, and keeps both the fix and the summary for itself.

One caution about where this pattern stops. An agent that answers questions one at a time, such as a support agent or document Q&A, should work out each answer itself, with no roster of checkers or voters regrading it, because every extra pass multiplies the cost of each answer. The exception is a user who explicitly asks for a checker.